A developer at a construction-software company reuses a two-step cleanup script from a colleague: switch Claude off in a Slack channel, then delete the channel's Claude data. His organization already runs with zero data retention, and the script never gets past its first step because the switch can't be changed.

The fix is to drop that step. In the Claude Tag API (beta, Claude Enterprise organizations only), a restricted compliance configuration such as zero data retention means that a channel's `enabled` setting, which controls whether Claude is on, can't be changed. Under that configuration, channel removal works even while Claude is on, although the API usually refuses such a removal otherwise. The first step therefore shrinks to finding the channel's `slch_` ID for the delete request. Since the usual refusal won't protect an active channel here and removal can't be undone, he verifies each ID before sending.